**We don't have Limble or any live link to our maintenance system. How badly does that hurt a root-cause investigation in Claude for Manufacturing?**

The root-cause-capa skill treats it as minor. Without Limble or another live CMMS (maintenance management system) connector, maintenance history still arrives in the same scheduled export as everything else, through the `data-consolidate` skill, and the maintenance-correlation check runs on it unchanged. Freshness is what you lose. A repair logged after the last export will not be on the timeline at all. For that reason the skill tells Claude to name maintenance explicitly as an export-sourced input in the evidence appendix, so that it does not read as live.